**What is `schema_enforcement_failed`? My handler for Claude Opus 5.5 responses has never seen it.**

It is a stop reason that Claude Opus 5.6 can return in the rare case where a response doesn't match your schema. It applies both to structured outputs and to strict tool use, where tools are marked `strict: true`. Your handler hasn't met it because Claude Opus 5.5 doesn't return it, and neither do Claude Opus 5, 4.8, 4.7, 4.6, 4.5, 4.1, Claude Sonnet 5.5, or Claude Sonnet 5. Amazon Bedrock behaves differently: there, the mismatch produces an error in place of this stop reason. When migrating from any of those models, upgrade to the latest version of your SDK and update the code that reads responses.